**Workspaces** selects whose spans a Claude OpenTelemetry destination receives, with three options: **All**, **Selected**, or **All except**. A second setting, **Span content**, appears in the destination's **Traces** section and has two options, **Metadata only** and **Full content**. You set both in the Claude Console when you configure the destination, which is the configuration that sends Claude API spans to your observability platform.